**Q: I saw Crossbeam in the Claude marketplace on claude.com. What is it actually for?**

Crossbeam appears there as a plugin, and its listing sums it up as a way to "explore partner data and ecosystem insights in Claude." Adding it connects your Claude workspace to Crossbeam, so that Crossbeam's Ecosystem Intelligence becomes part of the AI workflows you run in Claude. In practice, the listing describes Claude drawing on your partner and account information through the Crossbeam MCP Server while you chat. The plugin page on claude.com carries an "Add to Claude" button for setting up that connection.